Priya maintains a payments service. In the morning she wants her coding agent to ask her first, because she is editing delicate logic. After lunch she renames test fixtures and would rather stop approving every edit. She assumed she had to pick one level of caution and live with it.

Claude Code handles this with permission modes, which set how much Claude may do without asking. Pressing Shift+Tab cycles through them, so a single keystroke changes the arrangement. The three most used modes are default, where Claude asks before risky edits or commands; acceptEdits, where file edits and common filesystem commands go through; and plan, where Claude proposes and she approves before anything changes. These three are not the full list of modes. Priya can stay in default for the morning and press Shift+Tab to reach acceptEdits for the fixtures.